A theater lighting designer uses a small Python tool in which Claude generates cue sheets with the Claude API code execution tool, which runs code in a sandboxed container on Anthropic's infrastructure. The tool downloads each finished file and saves it under whatever name comes with it, straight into the project folder.

That habit is unsafe. A name containing directory parts, such as `../../settings.py`, could place the file outside the intended folder, which is called a path traversal attack. Every downloaded filename must be sanitized before writing, with `os.path.basename()` in Python or `path.basename()` in JavaScript and TypeScript. The files belong in a dedicated output directory.

```python
import os

def save(filename, data):
    os.makedirs("cue_sheets_out", exist_ok=True)
    safe_name = os.path.basename(filename)
    with open(os.path.join("cue_sheets_out", safe_name), "wb") as f:
        f.write(data)
```